An attorney who wants an internal investigation written up as a memo, or who wants an existing memo brought up to date, can ask in plain words: "draft the memo" or "update the memo". Running `/employment-legal:investigation-memo` has the same effect. All three triggers lead to Mode 4 of the internal-investigation skill, which ships in the employment-legal plugin of the claude-for-legal repository that Anthropic publishes on GitHub.